**Claude stopped after the opening message was deleted**

Halfway through a bug hunt in Slack, a backend developer named Mei deleted her opening post because it was badly worded. Her follow-ups in the same thread now get no answer from Claude.

This is how Claude Tag, Claude working in Slack, treats a thread's first message. When someone deletes it, Claude stops working in that thread and the session closes. The session is archived with its transcript, and that transcript includes the deleted message, so the deletion doesn't erase Anthropic's copy.

To continue, Mei starts a new thread. Editing the opening post would have avoided the interruption: when someone edits a message Claude read, Claude receives the edit as a note and keeps responding. Deleting a reply, as opposed to the first message, also leaves Claude responding.